Sending `POST /v1/organizations/plugins` does two things in one call: it creates a plugin owned by the organization and stores that plugin's first version. This first version becomes the served version, the one that members receive, and the response is the plugin object. The endpoint belongs to the Plugins API, open to Claude Enterprise organizations only. It needs an Enterprise Admin API key with the `write:plugins` scope, and the uploaded files must meet the API's upload requirements.